`BM25Index` is the Python class that the Claude Academy course "Claude with Amazon Bedrock" uses to set up BM25 (Best Match 25) keyword search for a RAG (retrieval-augmented generation) pipeline. Setup has three parts: create the store, add each text chunk as a dictionary with a `"content"` key, and search with a question.

```python
# Create a BM25 store
store = BM25Index()

# Add documents to the store
for chunk in chunks:
    store.add_document({"content": chunk})

# Search the store
results = store.search("What happened with INC-2023-Q4-011?", 3)
```